**Compaction, tool-result clearing and the memory tool: three targets**

The Claude API offers compaction, tool-result clearing and the memory tool for managing the context of long-running agents, and each one addresses a different kind of growth. Compaction summarizes a long, accumulating dialogue. Tool-result clearing drops bulky tool outputs that the agent can fetch again. The memory tool stores notes outside the context window so that knowledge survives between sessions. Compaction and clearing each need a beta header, while memory needs none. Because the three are aimed at separate problems, choosing among them begins with identifying which kind of growth the agent actually has.